`basePath`, in the RTMS quickstart of the Zoom plugin in Anthropic's knowledge-work-plugins repository, is the current page's pathname with any trailing slash stripped by `replace(/\/$/, '')`. A Zoom Realtime Media Streams (RTMS) app deployed behind a reverse proxy with a path prefix puts `basePath` in front of its API routes, because the quickstart requires relative paths in that setup and rules out the root-absolute form `fetch('/api/sessions')`.

```javascript
const basePath = window.location.pathname.replace(/\/$/, '');
fetch(`${basePath}/api/sessions`);  // NOT fetch('/api/sessions')
```